Before writing any code, Andre, an administrator of a Claude Enterprise law firm, wants to try one change from his terminal: marking a firm-owned Plugin as required.

The Set Plugin Installation Setting endpoint of the Claude Plugins API does this in a single curl call:

```bash
curl https://api.anthropic.com/v1/organizations/plugins/$PLUGIN_ID/installation_settings/$TARGET \
    -H 'Content-Type: application/json' \
    -H 'anthropic-version: 2026-10-21' \
    -H "Authorization: Bearer $ANTHROPIC_API_KEY" \
    -d '{
          "installation_preference": "required"
        }'
```

Andre sets `PLUGIN_ID` to the Plugin's ID (prefixed `plugin_`) and `ANTHROPIC_API_KEY` to an Admin API key with the `write:plugins` scope. `TARGET` is either `organization` or an RBAC Group's ID (prefixed `rbac_group_`). Choosing `organization` stops the Plugin from inheriting its marketplace's default, which he should consider before testing with it. The Plugins API is unavailable to Claude Console organizations and to organizations with HIPAA readiness enabled.